**The organization Webhooks API in the Claude API (beta)**

Among the beta organization endpoints of the Claude API is a Webhooks API, whose resource is the organization webhook endpoint: a destination belonging to an organization, to which deliveries can be sent. Every operation on this resource lives under one base path, `/v1/organizations/webhooks`. There are six of them: create, list, get, update, delete and regenerate signing secret.

Two of the six operations address the base path itself, with no identifier attached, and the HTTP method tells them apart:

```
POST /v1/organizations/webhooks
GET /v1/organizations/webhooks
```

The `POST` request creates an organization webhook endpoint. The `GET` request lists the webhook endpoints that the organization has. The remaining four operations (get, update, delete and regenerate signing secret) each act on one particular endpoint, so their paths continue with the `{webhook_endpoint_id}` of that endpoint.

The API also defines a type for an endpoint's state, named `BetaOrganizationWebhookEndpointState`:

```
BetaOrganizationWebhookEndpointState = "disabled" or "enabled"
```

This type expresses whether deliveries are sent to an organization webhook endpoint. It has exactly two possible values, the lowercase strings `"disabled"` and `"enabled"`. The `Beta` prefix in the type's name matches the status of the Webhooks API, which belongs to the beta part of the Claude API.